`created_at` and `deprecated_at` are RFC 3339 datetime strings on each item of the `anthropic_models` data source in the Anthropic Terraform provider. `created_at` records the time at which the model was released, and it may be set to an epoch value if the release date is unknown. `deprecated_at` records the time of the model's most recent deprecation. It is populated for models in the `deprecated` and `retired` lifecycle stages and is `null` while the model is `active`.